**I read somewhere that zIndex values should stay low in Zoom immersive layouts. Is that correct, and does the test machine matter?**

It is correct. The Immersive Experiences guide in the Zoom plugin, a partner-built Claude plugin in Anthropic's knowledge-work-plugins repository, recommends keeping zIndex values in the 0-10 range when building custom layouts with the Zoom Layers API, which replaces the standard gallery view with an app's own arrangement. The test machine matters too. Among its performance considerations, the guide says to test on lower-end hardware, and gives the reason in its own words: "not everyone has a fast machine".